**Q: Why would Anthropic keep a deprecated reasoning mode around at all? What problem does it still solve?**

It covers one gap: getting thinking from an earlier Claude model on which adaptive thinking isn't available. The mode is called extended thinking, and you need it only for a model like that.

The mechanics are short. Each Messages API request carries its own token budget in `budget_tokens`, inside a `thinking` object of type `"enabled"`. The model reasons against that budget first and then begins its answer.

```json
"thinking": {"type": "enabled", "budget_tokens": 2000}
```

Claude Opus 4.5 and Claude Haiku 4.5 are among the models that accept this. Claude 4.7 and later models return a 400 error for it, and adaptive thinking is the recommended alternative wherever it is accepted.